**Renaming a refused marketplace under `extraKnownMarketplaces`**

`extraKnownMarketplaces` is the Claude Code settings key you edit to keep an inline (`"source": "settings"`) marketplace whose name was refused.

1. In every settings file listing it, give the entry's key and `source.name` one new plain-ASCII name that doesn't look official. For managed settings, the administrator does this.
2. Run `claude plugin marketplace remove <old-name>`, or use the **Marketplaces** tab in `/plugin`. This uninstalls its plugins and deletes their data, options and secrets where it can.
3. Start Claude Code again, in the project's folder for a project settings file, and install the plugins from the renamed marketplace.